**I usually strip the assistant reply down to its text before the next turn. Is that fine once I've added an MCP server mid-conversation, and will the API query the server for its tools every time?**

Don't strip it. After you add an MCP connector server mid-conversation on the Claude Messages API (beta), the response starts with an `mcp_tool_listing` block, which records the tool list that the API fetched from the server. Return the assistant message unchanged in the next request, and keep sending both beta headers: `inline-tools-2026-09-15` and your one `mcp-client` header (`mcp-client-2026-09-15` or `mcp-client-2026-11-21`). The API then relies on the list in that block and doesn't ask the server again. If you would like to decide the list yourself, you can pin the MCP server's tool list.